Anthropic's guide to Claude for the legal industry lists the connectors (links that give Claude access to a data source) it considers most relevant to legal organizations. Docusign, Ironclad and Definely cover contract lifecycle and drafting. iManage and NetDocuments cover document management. Trellis and Midpage serve legal research and case law, Box and Datasite serve deal rooms and transaction documents, and Everlaw, Relativity and Consilio serve e-discovery and review.